An online quiz site for history fans, built in PHP, generates questions about wars and assassinations with Claude. Its developer wants a backup path ready in case a request is declined, and he has begun sketching his own wrapper around every call.

Before finishing that wrapper, he should look at refusal fallbacks, the Claude Platform name for this kind of handling. The Anthropic PHP SDK repository, `https://github.com/anthropics/anthropic-sdk-php`, has runnable refusal-fallback examples under `examples/`. They cover three subjects:

- registering middleware on the client side
- fallback state
- the server-side `fallbacks` parameter

Because these programs are written for the PHP SDK, they give him exact syntax to follow. The Python, TypeScript, Java, Go, Ruby and C# repositories carry refusal-fallback examples on the same subjects. Rust is the only Anthropic SDK whose `examples/` directory lacks them.